**Questions a budget owner asks about dynamic workflows**

Claude Managed Agents offers dynamic workflows in beta, under the header `managed-agents-2026-04-01`. A workflow is a program that an agent writes to run many agents, and a workflow run is one execution of it inside a session.

*Will a run appear as a separate charge?*
No. Nothing is charged for the run as such. The cost is the tokens that its agents use, priced the way all session tokens are, at the rates of whichever model consumed them.

*Does the session's budget cover runs?*
Yes. The model requests that a run makes count toward the budget of its session.

*Is the budget an exact ceiling?*
Not quite. Reaching it pauses all open runs, but a thread that has already started a model request finishes that request. With 30 threads working at that moment, the overshoot can be as many as 30 requests, one for each.

*How do I recognize a budget stop?*
The session reports `idle` with `budget_reached`. When a tool call is waiting as well, it reports `requires_action` instead.

*What restarts the work?*
Raise the budget or remove it. Two exceptions apply. Runs that an interrupt also paused aren't resumed by the budget change. And when the session's usage includes a model that has no list price, raising the budget isn't enough: only removal works.

*Can approval for more spending wait until next week?*
That risks losing the run. A run lives 24 hours by default, or for the lifetime that the agent sets, and pausing doesn't stop that clock. A run whose lifetime expires ends with `timeout_error`, even while paused. No event tells you which lifetime the agent chose.